**Q: Can Shippo in Claude check addresses? What about tracking?**

It handles both. The Shippo plugin for Claude, a shipping plugin in the Claude marketplace, validates addresses and also standardizes them, so you can confirm an address before you ship to it. For tracking, it follows packages across carriers, and its marketplace listing names USPS, UPS, FedEx, DHL, and 40+ carriers as the ones it connects to. The two features sit at opposite ends of a shipment: address validation is useful before you send the package, and tracking lets you check the delivery status once it is on its way.